**Before and After Claude Code at Brex: Five Tasks Compared**

Employees of the finance platform Brex told Anthropic, for an article dated October 30, 2025, how particular tasks changed once they used Claude Code, Anthropic's agentic coding solution.

| Task | Before | With Claude Code |
|---|---|---|
| Updating a simple string | Senior Content Designer Andy Reed filed a ticket and waited for an engineer. | Reed made pull requests directly. |
| Adding content guidelines to every design system component | The project stayed on the backlog indefinitely; Reed estimated weeks if not months by hand. | Reed completed it in a few days. |
| Adding data tables | The file edits and test configurations required specialized knowledge. | Any engineer could do it with the Data & Analytics team's AI data engineering agent. |
| Building a sophisticated submission agent | Such work would typically take days of development. | Hércules Gimenes of the Product AI team built one in a few hours at a company hackathon, using headless mode. |
| Finding information | Answers lived in some staff engineer's brain. | Sumeet Marwaha said they are in the codebase, "accessible to everyone." |

The guidelines Reed added came from internal style guides, accessibility standards and external best practices. Once they were embedded in the tools that engineers and designers use, constant cross-referencing became unnecessary and errors were reduced. Reed said he didn't know how he would have gotten even half his work done in the past month without Claude Code.

Marwaha, Brex's Head of Data & Analytics, described the data agent's effect as "like a 4x speed increase across maybe 2x more people that are contributing." His remark about finding information underlies the Brex practice called "Start with Discovery."